Eval results that remain below target on Claude Opus 5.6, even at higher effort, are a signal to move up a model on Claude Platform. Long-horizon agentic work and demanding reasoning lead to the same choice. The model for these cases is the most capable Claude model, Claude Fable 5.2 (`claude-fable-5-2`). Where zero data retention is in use, the organization should review the data retention requirements ahead of the switch.